Halfway through preparing a payment demand against a longtime distributor, a litigation counsel at a beverage company changes her mind. Working through her leverage and the damage a hard letter could do to the relationship, she concludes that a phone call would serve better. She asks whether the session was wasted.

The `demand-intake` skill, which belongs to the litigation-legal plugin in Anthropic's claude-for-legal repository, treats this as a valid outcome. It notes that some intake sessions end with "actually, don't send — let's negotiate directly," and that the intake record still has value in that case.

The skill does not decide whether a demand letter gets sent. Its job is to gather the parties, facts, legal basis, leverage and privilege filters before drafting. Her decision to negotiate is hers to make, and she keeps the record of what she worked out.